**Decision guide: answering "Who's using this?" in the litigation-legal plugin**

Part 0 of the cold-start interview, the setup skill of the litigation-legal plugin in anthropics/claude-for-legal, asks who will use the plugin day to day. The answer decides the work-product header placed on every matter briefing, chronology, privilege log and demand draft.

**Choose option 1, lawyer or legal professional,** if you are an attorney, a paralegal, or legal ops staff working under attorney oversight. Your outputs get the privilege header.

**Choose option 2, non-lawyer with attorney access,** if you are, for example, a founder, business lead, contracts manager, or in HR or procurement, and have an in-house or outside attorney to consult. Your outputs carry the "research notes, review with counsel" header.

**Choose option 3, non-lawyer without regular attorney access,** if you are handling the matter yourself. The header is the same as for option 2.

Neither non-lawyer option removes features: research, review, drafting and tracking all stay available. The skill has Claude explain a single time, and not on each output, that results will be framed as research for an attorney to review. In place of a verdict like "GREEN — sign it," the user gets findings and the questions to ask before signing.

Option 3 adds a pointer for finding a licensed legal professional. The skill calls the professional regulator's referral service the fastest starting point and names the state bar in the US, the SRA or Bar Standards Board in England & Wales, and the Law Society in Scotland, Northern Ireland, Ireland, Canada or Australia, or the equivalent body elsewhere. It notes that many offer free or low-cost initial consultations.